The **New Foundry** toggle controls which layout of the Microsoft Foundry portal you see when working with Claude. With the toggle off, you are in the classic layout. There, **Model catalog** in the left pane is where you find and deploy a Claude model, and **Models + endpoints**, under **My assets**, shows your deployments along with their endpoint details.